Dmitri stopped Claude Code just before it pushed his branch, having spotted a half-written test among the changes. His shell now shows a new commit that he didn't type, and he worries that removing it will cost him the afternoon's edits.

He was running `/ship`, the Claude Code command that can commit, push, and open a pull request. In a terminal, it shows a line ending `(esc to cancel)` before the commit and again before the push. Dmitri pressed `Esc` at the second one. Canceling before the push doesn't roll anything back, so a commit that `/ship` already made stays.

To undo that commit and keep his files, he runs this in his shell:

```
git reset HEAD~1
```

He can then finish the test, or set it aside with `git stash push -u -- <file>`, before typing `/ship` again.